**IP allowlist entries that Managed Agents depends on**

IP allowlisting (beta) rejects requests to covered endpoints from unlisted addresses. For Claude Managed Agents (beta), where it works only on the first-party Claude API, three groups of addresses are easy to overlook:

- Servers that send tool results or approvals. Without them, sessions waiting on those stay paused.
- Self-hosted sandbox workers and the sandboxes they launch. Without them, sessions can stay queued or stop making progress.
- People and scripts that stop an agent. Without them, nobody at those addresses can interrupt a session, so it keeps running.